Getting a plain-text copy of the Claude Code conversation you are in, or placing it on the clipboard, takes one command. Typed alone, it asks through a menu which of those two destinations you want. Followed by a filename, it shows no menu and writes the file directly, with the restriction from v2.1.327 onward that the name must not belong to an existing file. The command is `/export`.